**Q: Our accepted-lines total in Claude Code analytics dropped sharply on the 1st. I assumed it was an all-time count. Is something broken?**

A drop at the start of the month is expected, because the figure isn't cumulative. Usage metrics in Claude Code usage analytics display data for the current calendar month, and they reset when a new month begins. A total you read in the first few days therefore covers only those days. For following trends over time, use the historical data visualization, which has daily granularity. On the Usage tab, which refreshes daily, activity trends show active users and sessions by day, and lines accepted over time breaks down accepted code lines by day.